**`AZURE_FEDERATED_TOKEN_FILE` is missing in my AKS pod that's supposed to call Claude. What am I forgetting?**

With Entra Workload Identity enabled on Azure Kubernetes Service (AKS), check three settings. The ServiceAccount needs the `azure.workload.identity/client-id` annotation set to your managed identity's client ID. The pod needs the label `azure.workload.identity/use: "true"`, and it must run as that account through `serviceAccountName`.

```yaml
apiVersion: v1
kind: ServiceAccount
metadata:
  name: claude-inference
  namespace: inference
  annotations:
    azure.workload.identity/client-id: <IDENTITY_CLIENT_ID>
---
apiVersion: v1
kind: Pod
metadata:
  name: inference-worker
  namespace: inference
  labels:
    azure.workload.identity/use: "true"
spec:
  serviceAccountName: claude-inference
  containers:
    - name: app
      image: your-registry/inference-worker:latest
```

With those in place, the `azure-workload-identity` webhook injects `AZURE_FEDERATED_TOKEN_FILE`, `AZURE_CLIENT_ID` and `AZURE_TENANT_ID`, which the pod uses to obtain the Entra token it exchanges for Claude API access.